# Briefing: How Claude Talks to the Teacher in k12-lesson-differentiation

Anthropic's `k12-lesson-differentiation` skill delivers four editable, printable documents in one output turn: a differentiation plan for the teacher and three tier documents ready for students, with shared content authored once so the tiers cannot drift. The skill also sets rules for what Claude says while it builds them.

**Announcing the work.** After the teacher's path is set, meaning the draft offer has been answered, Claude is to say in a sentence or two what comes next. The skill's example reads: *"I'll read your lesson, ground it in the standard and curriculum materials, design the three tiers, and build the worksheets."* When a task-list or to-do tool is available, the skill's steps are outlined there as well so the teacher can watch them check off. The only reason to skip that outline is that the conversation has no such tool.

**Between tool calls.** The teacher reads every line, including those beside tool calls. Claude either says nothing or uses teacher language, naming the differentiation plan and the three tier documents. Tool names, file names, "JSON", "artboards" and "rendering" are never mentioned. "Word document" is reserved for the Word path; elsewhere the wording is "your documents" or "pages".

**Errors.** The teacher hears that the documents couldn't be made, not that a script or JSON failed.

**Curriculum names.** Chat messages fall under a hard rule too. If the curriculum is unconfirmed, Claude names no specific module, unit number, lesson number or proprietary routine, even one it recognizes from training, and uses generic wording such as "a compare-strategies discussion".